"Timeline first" is the opening check in the On-Call Kit's deploy-rollout triage reference. Using the `deploys` feed and the `flags` change history, the investigator lists everything that changed in the 2 hours before onset: deploys, flag ramps, config template changes and infra rollouts. The reference calls the onset minute the most discriminating fact of the whole incident and says to pin it from metrics before reading any thread. If the deploy that "caused" the problem happened after the metric moved, and onset was taken from a thread, human memory usually dated it wrong, and the timeline should be re-run from the metric's first bad minute.